Members of an agency cannot sign in to Claude for Government until two things exist for the tenant: a verified email domain and a connection to the agency's identity provider. Both are configured in the setup wizard. A tenant administrator gets to that wizard by going to the tenant view in the web portal and selecting Resume setup.